**Two causes of a 404 when fetching a Claude Tag Bundle Target**

A request for a single attachment between a Claude Tag Bundle and a Slack channel or workspace can come back with 404 even when `target_id` is or was a real identifier. One cause is that the attachment, called a Bundle Target, has been detached. Another is that `target_id` identifies the Bundle Target of a different Bundle. The request in question is a GET to `/v1/organizations/claude_tag/bundles/{bundle_id}/targets/{target_id}` in the beta organization API, known as Get Bundle Target.